**Q: Is `.worktreeinclude` only honored when I start Claude Code with `--worktree`? I mostly use subagents.**

It covers more than that flag. `.worktreeinclude` lists gitignored files, such as `.env`, to copy from your main repository into each new git worktree, and Claude Code reads it when Claude creates a worktree in any of three ways: via `--worktree`, via the `EnterWorktree` tool, or for a subagent that uses `isolation: worktree`. A subagent running with `isolation: worktree` therefore gets the listed files too. The same limit applies in all three cases: only files that match a pattern in `.worktreeinclude` and are also gitignored get copied.